**Asking for access once instead of five times**

An engineer at a vineyard-irrigation company is about to run the agent's tools on the company's own machines. The cloud administrator is leaving for two weeks, so the access request has to be complete the first time.

That process is a self-hosted sandbox worker, and on Claude Models on Google Cloud (Anthropic managed) one grant on the Google Cloud project covers it. Both `roles/claude.user` and `roles/claude.admin` include every IAM permission a worker needs.

The request can explain what the worker does. Through `environments.processWork`, it polls for work, acknowledges work items, sends heartbeats for them, stops them and updates them. Running a session takes further permissions, for example `sessions.get` to read the session and its events, `sessions.update` to send tool results, and `skills.get` to download the agent's skills. `roles/claude.viewer` falls short, since it lacks `environments.processWork` and `sessions.update`.